**Why renaming a session can fail (Python Agent SDK)**

A blank title, a malformed ID and a missing session are three inputs that stop a session rename in the Python Agent SDK. A title with nothing left once whitespace is stripped counts as empty, and it leads to `ValueError`, as does a session ID that isn't a valid UUID. A session that can't be located leads to `FileNotFoundError` instead. Both errors come from `rename_session()`.

```python
from claude_agent_sdk import rename_session

# Each call on its own raises ValueError:
rename_session("not-a-uuid", "New title")
rename_session("550e8400-e29b-41d4-a716-446655440000", "   ")
```